Of the three data categories that the Enterprise Frontier Safeguards (EFS) beta can place in a customer's bucket, one never holds prompts and responses. It contains the Safety Cases that the customer's team reviews, along with Safety Notices and the customer's own Safety Case Responses. EFS calls this category Safety Correspondence. Prompts and responses appear in the other two categories, Sealed Safety Data and Transcripts.